Four steps remove a classic claude.ai project (`is_coordinated: false`) that still has chats, using the Compliance API for Claude Enterprise:

1. Collect user IDs from List organization users.
2. Find the chats with `GET /v1/compliance/apps/chats?user_ids[]={user_id}&project_ids[]={project_id}`. The `project_ids[]` filter works only alongside one or more `user_ids[]` values.
3. Send `DELETE /v1/compliance/apps/chats/{claude_chat_id}` for each chat, which cannot be undone, or move the chat out of the project in claude.ai.
4. Call Delete project again, which answers 409 while any chat remains attached.